Subsampling the larger dataset is the fix when a single system, such as one sequencing technology, dominates an integration, since the cause is unbalanced sizes. Gene name mapping is the fix when the datasets share few genes, which happens because they come from different platforms. These diagnoses and solutions for cross-system single-cell integration are those of the troubleshooting table in the scvi-tools skill's sysVI reference, which belongs to the bio-research plugin in `anthropics/knowledge-work-plugins`.